No objection to a subpoena should be put in writing until its jurisdiction, rule currency and waiver risk have been verified; the triage memo in Anthropic's claude-for-legal litigation-legal plugin marks that requirement `[SME VERIFY]` and applies it to every row of its table. The columns are Objection, Legal basis, Applies to, Strength and SME verified?. Relevance, burden, privilege, duplicative and other grounds each get a row, and privilege (attorney-client, work product) comes pre-rated "strong (always)". The table is the subpoena-triage skill's objections framework.